A Ruby service that writes delivery-route notes for a bakery chain keeps getting 401 responses from the Claude API on a developer's workstation. The client is built with `Anthropic::Client.new` and relies on an `ant auth login` sign-in. Knowing that the `anthropic` gem (through at least version 2.22.0) never renews that sign-in, he has already run `ant models list`, which does renew it. The command succeeded, yet the service still fails.

When the 401 outlasts a renewal, the next thing to check is whether the `ant` command-line tool and the gem are reading different folders. If they are, the tool may be saving its new token somewhere the gem never looks. The setting to inspect is the `XDG_CONFIG_HOME` environment variable, so he checks its value before making any change to his Ruby code.